**What beta header value does Claude Managed Agents use? And is it further along on the Claude API than on the cloud platforms?**

The beta header value is:

```
managed-agents-2026-04-01
```

The status is the same everywhere. Claude Managed Agents is in beta on all four platforms that offer it: the Claude API, Amazon Bedrock, Claude Platform on AWS, and Claude Models on Google Cloud (Anthropic managed). The operator differs, though. On Amazon Bedrock, AWS operates the service, while Anthropic operates it when you use Claude Platform on AWS or Claude Models on Google Cloud (Anthropic managed).